**Q: 529s come through `api_retry` as `'rate_limit'`, right? My handler for them stopped firing.**

That was the older behavior. Version 0.3.150 of the Claude Agent SDK for TypeScript changed the `api_retry` system message to report `error: 'overloaded'` for 529 responses. The `'rate_limit'` value became reserved for 429 responses.

A consumer that handled 529 through `error === 'rate_limit'` has two ways to fix the check on the `api_retry` message. It can also match the new value, or it can switch to the status code:

```ts
// Option 1: match both values
error === 'rate_limit' || error === 'overloaded'

// Option 2: match the 529 status directly
error_status === 529
```

The first option matches both 429 and 529 responses, and the second matches only 529.